A producer at a small video agency keeps every shoot, edit and client sign-off in Hive, and she has started using Claude during the day. She wonders whether the two can work together, so that Claude can deal with the projects she already tracks there.

The Claude marketplace has a plugin for this, named Hive, listed at claude.com/marketplace/plugins/hive. Its one-line description reads: "Manage projects, tasks, approvals, resources, and customer work in Hive." That list matches her week: shoots are projects, edits are tasks, sign-offs are approvals, and client jobs are customer work.

To get it, she opens the listing and selects "Add to Claude", which opens in a new tab. The plugin connects Claude to her Hive workspace and authenticates through her Hive account.